**Pull request description: handle Claude API refusals in the Python reply path**

*Problem.* Users sometimes saw a blank reply with no exception in the logs. These were refusals, meaning requests that Claude declined. A refusal that arrives ahead of any output leaves `content` empty, and our handler read `content` without checking anything else.

*Change.* The handler now tests `stop_reason` first. `log_refusal`, `show_notice` and `render` are our own helpers.

```python
if response.stop_reason == "refusal":
    log_refusal(response.stop_details.category, response.model)
    show_notice("This request couldn't be answered.")
else:
    render(response.content)
```

*Why the notice is our own text.* A refusal that matches no named category has `null` in both `category` and `explanation`, so there may be nothing from the API to display. We don't retry in the hope of filling those fields, because a retry doesn't change them. The branch depends on `stop_reason` alone.

*Why we log two values.* Category plus `model`, recorded for each refusal, shows which prompts and which models produce refusals. Teams copying this change into other languages need a different field name: `stopDetails.category` in the Java and PHP SDKs, and `StopDetails.Category` in the C# and Go SDKs.

*Not covered here.* We use client-side fallback, which retries a refused request on another model through middleware. That middleware handles calls to the beta Messages methods and no others. A retry handler, a background worker or a subagent can also send a request without fallback. Reviewers, please list any such call sites that you own, so that they get this check too.